**`effort.level` and `$CLAUDE_EFFORT`**

`effort.level` is a field in the JSON input that Claude Code passes to hooks, and `$CLAUDE_EFFORT` is an environment variable. Both carry the active effort level. Hooks received the two starting with Claude Code 2.1.133 (May 7, 2026), and the same release made `$CLAUDE_EFFORT` readable by commands run through the Bash tool.

```bash
echo "$CLAUDE_EFFORT"
```